**Checking a channel's connections in Claude Tag**

In Claude Tag, which brings Claude into Slack channels, one message reports which connections a channel has:

```text
@Claude what can you access from this channel?
```

A connection links the channel to an outside tool, such as Notion for docs, HubSpot for CRM records or BigQuery for warehouse queries. Send the question in the channel where the work will happen, before relying on a prompt that needs one of those tools. If the connection you need is absent, an admin can add it.